The platform engineer at a fitness app company wants to shrink Claude's write access from every repository in the `acme` GitHub organization to just one. She replaces `acme/*` with `acme/api` and assumes that a reduction faces no checks on additions.

For Update Bundle Repositories in the Claude Tag API (beta; Claude Enterprise organizations only), this change counts as an addition. An added entry is one that a current read of the Claude Tag Bundle doesn't return in the same list. Narrowing `acme/*` to `acme/api` qualifies, and so does sending a name that only an earlier read returned.

Every added entry must be in a connected GitHub organization. On github.com, that means Claude's GitHub App is installed and the organization is connected in claude.ai. Because `acme/api` names one repository, the GitHub App must also reach it.